**Briefing: The Risk Assessment Document**

The risk assessment skill in Anthropic's Bio-Research plugin directs Claude to produce a 2-page Risk Assessment Document for a scientist's project. The first page is an Assumption Analysis Table with a risk profile summary, and the second is a Risk Mitigation Plan.

**Page 1.** Every assumption gets a row with these entries:

- Type: Bio for biological reality or Tech for technical capability.
- Risk: a score from 1 (very likely) to 5 (very unlikely).
- Time: the months needed to test it.
- Notes: the rationale for the score.

Below the table, the summary counts total assumptions, high-risk assumptions (scores 4-5) and late high-risk assumptions (>18 months). It identifies the critical path, which is the chain of dependent assumptions, and closes with an overall assessment given as a Green, Yellow or Red light with an explanation.

**Page 2.** The plan takes the top 3 high-risk assumptions in turn. Each is stated clearly, with its current risk level and timeline, an explanation of why the risk exists, a mitigation strategy and a go/no-go experiment, which is a test whose outcome determines whether to proceed. A revised timeline follows this template:

```
Month 0-6:   [Early go/no-go experiments]
Month 6-12:  [Based on go/no-go results]
Month 12-18: [...]
Month 18+:   [...]
```

Contingency plans set out a Plan B or Plan C for the failure of particular assumptions, along with the multiple paths by which the project can still succeed.